`/imessage:access group add` enables one group chat in the Claude Code iMessage plugin, and `/imessage:access group rm` disables it again. Groups are off by default, so each has to be opted in individually, keyed on its chat GUID, the identifier of that conversation. The GUID must be quoted, since the semicolons in it are shell metacharacters.

```
/imessage:access group add "iMessage;+;chat123456789012345678"
/imessage:access group rm "iMessage;+;chat123456789012345678"
```